**`onFailure` on `HookCallbackMatcher`**

`onFailure` is an optional field of `HookCallbackMatcher`, the hook configuration object in the TypeScript Agent SDK. It accepts one of two strings, `"continue"` or `"block"`. With `"block"`, the action is blocked when a hook callback fails. The field sits beside the required `hooks` array and the optional `matcher` and `timeout` fields.

```typescript
interface HookCallbackMatcher {
  matcher?: string;
  hooks: HookCallback[];
  timeout?: number;
  onFailure?: "continue" | "block"; // "block" blocks the action when a callback fails
}
```